One short Python file is all that a technician at a community radio station wants to deploy while testing whether Anthropic can ask his server for approval. For Inference hooks (Claude Enterprise organizations only), this AI security server allows everything:

```python
from http.server import BaseHTTPRequestHandler, ThreadingHTTPServer


class VerdictHandler(BaseHTTPRequestHandler):
    protocol_version = "HTTP/1.1"

    def do_POST(self):
        self.rfile.read(int(self.headers.get("Content-Length", 0)))
        verdict = b'{"action": "allow"}'
        self.send_response(200)
        self.send_header("Content-Type", "application/json")
        self.send_header("Content-Length", str(len(verdict)))
        self.end_headers()
        self.wfile.write(verdict)


ThreadingHTTPServer(("", 8000), VerdictHandler).serve_forever()
```

Setting `protocol_version` to `"HTTP/1.1"` keeps the connection open between verdicts. The `self.rfile.read` line drains the body, since transcripts can run to megabytes.

The process listens on port 8000, so it needs a public `https://` URL in front, for example a TLS-terminating reverse proxy on a host the station controls. A reverse-tunnel service won't work. The code verifies no signatures, and he must add that before enforcing.